**Our app already pulls in zod 4. My understanding is that the Anthropic sandbox-runtime library is written so it still gets the v3 API in that situation. Can you confirm?**

That is right. Anthropic Sandbox Runtime (`srt`, published on npm as `@anthropic-ai/sandbox-runtime`) declares its `zod` dependency with the range `^3.25.0`, and the library imports from `zod/v3`. That import path exists from zod 3.25 on, which matches the lower bound of the range. The project gives the purpose directly: importing `zod/v3` lets the library keep the v3 API where a dependency tree resolves `zod` to version 4.